**If `ant apply` is the recommended route for Claude Managed Agents, when would anyone call the Ruby SDK's create methods for agents and environments?**

When provisioning has to happen programmatically. That is the case that `client.beta.agents.create` and `client.beta.environments.create` are meant for in the Anthropic Ruby SDK. If nothing forces you to build these resources from code, define them as version-controlled files and let the `ant apply` CLI command create and update them.

Should you need the in-code route, one rule still applies: an agent is persistent, so in production `client.beta.agents.create` runs during setup and never in the request path. Store the ID that it returns and hand that ID to each `client.beta.sessions.create` call afterwards.